A provost at a university chairs a committee that is comparing AI tools for the campus. A colleague forwards her a note about a free Claude offering for teachers, and she asks whether that one is meant for her institution or whether there is a version designed for colleges and universities.

The version for her is Claude for Education, which is Claude tailored for higher education institutions. The offering in her colleague's note is a different one: Claude for Teachers is for U.S. K-12 schools and districts. Since the provost's university is a higher education institution, Claude for Education is the product that her committee should look at. It launched with Learning mode, new programs for students, and campus-wide access at three institutions.